The tres-report-create skill, part of the TRES Finance plugin for Claude Code, singles out three reports that need more than the standard export parameters (`exportFormat`, `exportName`, `currency` and `outputFormat`). They are `ROLLUP_BREAKDOWN`, `COST_BASIS_INVENTORY` and `ARCHIVED_BALANCES`. The first two take extra query parameters, and the third depends on a prerequisite, an existing commit snapshot. When these requirements are left unmet, the report errors, comes back empty or stays pending.